`reportlab.platypus` is the module that Anthropic's `pdf` skill (anthropics/skills repository) uses for multi-page PDFs. The example creates a `SimpleDocTemplate`, appends `Paragraph`, `Spacer` and `PageBreak` objects to a list called `story`, and finishes with `doc.build(story)`. Styles such as 'Title', 'Normal' and 'Heading1' come from `getSampleStyleSheet()` in `reportlab.lib.styles`.

```python
from reportlab.lib.pagesizes import letter
from reportlab.platypus import SimpleDocTemplate, Paragraph, Spacer, PageBreak
from reportlab.lib.styles import getSampleStyleSheet

doc = SimpleDocTemplate("report.pdf", pagesize=letter)
styles = getSampleStyleSheet()
story = []

title = Paragraph("Report Title", styles['Title'])
story.append(title)
story.append(Spacer(1, 12))

body = Paragraph("This is the body of the report. " * 20, styles['Normal'])
story.append(body)
story.append(PageBreak())

story.append(Paragraph("Page 2", styles['Heading1']))
story.append(Paragraph("Content for page 2", styles['Normal']))

doc.build(story)
```